**Q: If my self-hosted Claude Managed Agents agent authenticates with a workload authorization grant, can the receiving side tell which end user started the session?**

The grant identifies the agent, not a user. In self-hosted Claude Managed Agents, where you run the server, its database, and the sandboxes, a workload authorization grant carries these values:

- The agent's ID
- A tenant ID
- A workspace ID
- Any scope set on a `wag` vault credential
- Any authorization server tenant (`aud_tenant`) set on that `wag` vault credential

In the documented grant setup, the tenant ID and the workspace ID are always `default`. Those two fields therefore can't distinguish one caller from another, and the identity that the grant conveys is the agent's.